**Community Moderator appointment in the MCP project**

Community Moderator is the Model Context Protocol (MCP) project role responsible for Code of Conduct enforcement and incident handling. It needs 1 sponsor, who must be a Core Maintainer or a Lead Maintainer. The sponsoring Core or Lead Maintainer is also the approver, so one person both backs the nominee and approves the appointment.